`DEBANK_API_KEY` is the setting that the tres-asset-balance-validation skill, part of the TRES Finance plugin for Claude Code, needs in order to check TRES wallet balances against DeBank. The skill tells Claude to read the key from the plugin's user config and not to ask the user to paste it in chat. When the value is absent or empty, Claude is to stop and display this message:

> "DEBANK_API_KEY is not configured. Please add it via the plugin settings (obtain your key at https://cloud.debank.com)."